**Q: First day with Access Transparency. In plain terms, what does one of its events tell me?**

Access Transparency records human access to your organization's data by Anthropic personnel, and each record is an activity on the Compliance API Activity Feed. Its `type` is the string `"anthropic_access"`. On top of the standard Activity fields, the event answers five questions:

- **Who:** `actor` and `accessor_department`, the Anthropic team that performed the access.
- **Why:** `reason_code`.
- **When:** `accessed_at`.
- **What:** `resource_details`, which describes the content that was accessed.
- **Where it belongs:** `organization_id` and `organization_uuid`, plus `workspace_id` and `workspace_uuid`.

Keep two limits in mind. The `actor` never identifies an individual employee, and the workspace fields can be empty: `workspace_id` may be null and `workspace_uuid` may be absent.